A full exchange with a Claude Managed Agents agent can happen without leaving the terminal, as long as an agent and an environment already exist. In the `ant` CLI the exchange breaks into three steps:

1. Open a session and note the `id` in the output. This is `ant beta:sessions create`.
2. Post your user message to that session with `ant beta:sessions:events send`.
3. After the agent has answered, read the conversation through `ant beta:sessions:events list`.

Steps 2 and 3 receive the session's `id` as `--session-id`.